Suggestions tailored to each customer's preferences and past purchases were a future goal that J.Crew had for its AI stylist as of November 12, 2026, along with expansion into more markets and product lines. J.Crew intended to pursue these changes over time, following that day's U.S. launch of the Claude-based tool called Style Advisor.